A $5M unfunded trust and a $50k titling gap can land in the same "High" category, yet the bigger item belongs ahead of the smaller one. This illustrative pairing shows why a tier alone doesn't settle the order of estate-plan flags, and why dollar size and consequence are weighed within the tier. Items that can't be compared for lack of plan data or account data are called out openly, never dropped without mention. Both rules are instructions to Claude in the estate-and-tax-brief skill of Anthropic's Claude for Financial Advisors plugin.